**Q: I'm reviewing the permissions in the riv2025 agent demo. My understanding is that the backend testing fix also widened what the agent could do in AWS. Is that so?**

Yes. According to the CLAUDE.md in Anthropic's archived riv2025-long-horizon-coding-agent-demo repository, the issue #22 fix added AWS data-plane commands to the agent's security allowlist: DynamoDB scan/query, CloudWatch logs and Lambda invoke. It also added IAM permissions in the CDK stack under the name `AgentCoreBackendTestPolicy`, scoped to canopy-* resources. The same fix changed the agent's instructions. The prompts gained examples for all categories using backend-verify.cjs, the script that verifies tests by running shell commands, and the initial and continuation messages in `claude_code.py` gained category-specific verification guidance. The README recommends checking the IAM policies and command allowlist against your own threat model before deploying to accounts with real workloads or data.